A sales-operations assistant gains new integrations every month, and its tool list is heading toward several hundred. The team lead wants to know whether the growth will hurt the answers, the budget, or both.

Anthropic measured this with an issue-triage agent on a model earlier than Claude Haiku 5.5, Sonnet 5.5, Opus 5.5 and Fable 5.2. The agent had two tools of its own plus real definitions from public MCP servers, up to 502 tools in total. With every definition loaded, run cost rose from $0.55 to $1.02, tracking the schema tokens on each request. With the extras marked `defer_loading` behind tool search, which loads definitions only when needed, cost stayed flat at about $0.56.

Accuracy was in the same range either way, and that model never called a wrong tool. At that scale unused definitions cost money, not correctness, so the team's case for deferring its extra tools is the budget.